**`Invalid ANTHROPIC_CUSTOM_HEADERS · Fix the environment variable`**

Claude Code shows this message when a header name or value you set in the `ANTHROPIC_CUSTOM_HEADERS` environment variable contains a character that an HTTP header can't carry. The description identifies the faulty `Name: Value` pair by counting:

```text
distinct header 2 of 3 parsed from ANTHROPIC_CUSTOM_HEADERS
```

It repeats neither the name nor the value, since you chose both. To fix it, keep one `Name: Value` pair per line and rewrite the pair that the count points to.